The `configs` object adjusts individual member tools of `computer_toolset_20260801` or `browser_toolset_20260801`, the client toolsets of the Claude Messages API. Its keys are member names, and each value accepts only `enabled` and `defer_loading`. A member you leave out keeps its defaults; an absent value, `{}` and a restated default are equivalent. The API rejects an unknown member name, any other field in a member's value, and a `configs` that disables every member. For that last case, omit the toolset entry instead.